**Q: Where does Graphite's leadership think software development is heading?**

Tomas Reimers, co-founder of the developer platform Graphite, gave a ten-year prediction in Anthropic's case study on the company's Claude-powered code reviewer. "Our belief here at Graphite is 10 years from now, individuals aren't going to write software," he said. In his forecast, LLMs (large language models) take over most of the writing: "LLMs will write the majority of the code, and they'll be guided by or collaborate with humans who connect their product to the outside world." Reimers framed this as Graphite's belief about the coming decade.